**We've shipped our first couple of machine learning models to production. I assume that puts us mid-scale for AI experience in Anthropic's readiness matrix?**

That's right. The dimension is called AI/ML maturity, and the readiness matrix in Anthropic's Enterprise AI Transformation Guide scores "Initial ML models in production" at 3-4, the level named "Growing capability." An organization with no AI experience that is still exploratory scores 1-2, or "Building foundation." Reaching 5-6, "Transformation ready," requires multiple AI applications deployed. AI/ML maturity is one of eight dimensions in the matrix, so its score contributes up to 6 of the 48 possible points.